Marcus noticed that when a helper program inside his filter was killed, the request sailed through.

On Claude Code's self-hosted Agent Proxy, the request hook (the executable named `request`) passes a request whenever it exits 0, even if a program it started was killed. The hook should fail closed. That means putting `|| exit 1` on every read and command, since exit 1 makes the proxy answer 503. It also means avoiding pipelines, because in `sh` a pipeline's status is its last command's alone. With `grep`, only exit 1 counts as no match:

```sh
#!/bin/sh
IFS=' ' read -r method target version || exit 1
[ "$CLAUDE_AGENT_PROXY_BODY_TRUNCATED" = 0 ] || exit 2
grep -aq 'do-not-upload'
case $? in
  0) exit 2 ;;
  1) exit 0 ;;
  *) exit 1 ;;
esac
```

Marcus's rule now passes a request only after a completed search.